Nobody at the home-brewing recipe app dares to touch the list of return addresses for Claude account login. The entries are in a confusing order, one is obsolete, and a developer wants an IPv6 loopback entry for local work. The team assumes that any edit triggers a wait.

None of these edits does. The app uses Sign in with Claude (beta), and those addresses are the OAuth app's redirect URIs in the Claude Console. While no review is in progress, a live app needs no domain proof and starts no review for these changes:

- Adding a URI on `localhost`, `127.0.0.1`, or `[::1]`
- Removing URIs
- Reordering URIs

The team can add the `[::1]` address, delete the old entry, and sort the rest. If a review is underway, the rule is stricter: any redirect URI change then needs the homepage on a proven domain.